**This repository is private.** is the notice that the developer portal for Anthropic's directory shows for a plugin kept in a private GitHub repository. Along with it, the portal asks you to confirm two things: that the repository's source is uploaded to Anthropic for automated scanning, and that it is visible to Anthropic reviewers. Agreeing to this source upload is one of the conditions for the portal to read a private repository.